**Honest beginner question: I only hand over an ID, so how can the Claude API know what my last request looked like?**

The ID is a lookup key. Cache diagnostics, the Claude API feature for explaining prompt cache misses, runs in three steps:

1. When a request includes the `diagnostics` object, the API stores a lightweight fingerprint of it under that response's `id`.
2. When your next request names that `id` in `diagnostics.previous_message_id`, the API rebuilds a fingerprint for the new request.
3. It compares the new fingerprint with the stored one.

The result comes back in a `diagnostics` object on the response, which describes the first point where the two requests diverged. A request sent without the `diagnostics` object has no stored fingerprint to look up.